Three Terraform actions destroy a Claude Tag channel resource. Editing the Slack workspace and channel IDs in `slack` does it, deleting the resource block does it, and so does `terraform destroy`. Each one can be stopped at the plan stage: the plan fails for as long as the `anthropic_beta_claude_tag_slack_channel` resource has its `deletion_protection` argument at `true`. Claude Tag's API is a beta that only Claude Enterprise organizations can use.